GitHub is where Anthropic's "The Complete Guide to Building Skills for Claude" recommends starting skill distribution. The skill should be hosted in a public repo with a clear README that contains installation instructions, along with example usage and screenshots. The guide adds a caution about that README: it is written for human visitors and is separate from the skill folder, which should not contain a README.md.